Two figures, 56% fewer alerts and answers 65% faster, come from two different teams at the online car retailer Carvana. The 56% drop was in the retail science team's Slack channel, where the root causes behind alerts were being resolved. The 65% gain applied to issue and alert triage on the wholesale platform team, where the AI in Slack looked through tickets and code on its own. Anthropic's customer case study reported both numbers as results of Carvana's use of Claude Tag.